**Q: About 2% of our support emails keep failing schema enforcement on Claude Opus 5.6, however often we resend. They're the ones that never mention an order number. More retries?**

More retries rarely help here. On Claude Opus 5.6 and Claude Sonnet 5.6, `stop_reason: "schema_enforcement_failed"` means the structured output never matched your JSON schema, and resending does little when the input lacks a required value or is a case the schema can't express.

Give every possible reply a place in the schema, allowing `null` wherever the prompt allows a missing value:

```json
{
  "type": "object",
  "properties": {
    "order_number": {"type": ["string", "null"]}
  },
  "required": ["order_number"],
  "additionalProperties": false
}
```

Write the type this way because OpenAPI's `nullable` returns a 400 on these models. For emails that still don't fit, log the request or pass it to a person.